Python code that needs schema-validated arguments from Claude can build the tool as a dictionary and pass it to the Anthropic Python SDK. The example below requires a string `location`, limits `unit` to two values and disallows extra properties. With `claude-opus-5-6`, conformance is guaranteed on a `tool_use` stop reason because of the `"strict": True` entry, the switch for strict tool use.

```python
weather_tool = {
    "name": "get_weather",
    "description": "Get the current weather in a given location",
    "strict": True,
    "input_schema": {
        "type": "object",
        "properties": {
            "location": {"type": "string"},
            "unit": {"type": "string", "enum": ["celsius", "fahrenheit"]},
        },
        "required": ["location"],
        "additionalProperties": False,
    },
}

client = anthropic.Anthropic()
response = client.messages.create(
    model="claude-opus-5-6",
    max_tokens=1024,
    messages=[{"role": "user", "content": "What's the weather like in San Francisco?"}],
    tools=[weather_tool],
)
```